Microsoft Entra Privileged Identity Management (PIM) can block admin deployment of Claude for Word. The Integrated apps page in the Microsoft 365 Admin Center does not recognize admin roles activated through PIM, so the deployment fails. Microsoft lists this as a known issue with tracking ID 11126536. The workaround is to deploy from an admin account that has the required role assigned as permanently active rather than PIM-eligible. Individual users can still install the add-in themselves.